**Requests succeed on Claude Fable 5.2. Am I finished migrating?**

*I moved from Claude Opus 5, fixed all the 400s, and everything runs. I'd love to keep my tuned effort setting and prompts as they are and ship. Anything left?*

Three checks remain. First, repeat your effort sweep, meaning run your own evals across effort levels on `claude-fable-5-2`. Second, measure cost and latency again to set new baselines. Claude Fable 5.2 costs $8 USD per million input tokens and $40 USD per million output tokens, versus $5 USD and $25 USD for Claude Opus 5, and if you use fast mode you should baseline against the fast mode prices. Third, review the system prompts, skills and other instructions you carried over, since they were designed for earlier models.